**Q: What will the finished earnings update be called on disk? I'd like to know how the earnings-analysis skill names things before I start filing these.**

The earnings-analysis skill, found in the earnings-reviewer agent plugin of Anthropic's financial-services repository, names its DOCX report with this pattern:

`[Company]_Q[Quarter]_[Year]_Earnings_Update.docx`

The company comes first, then the letter Q with the quarter, then the year, and the name ends in `_Earnings_Update.docx`. Underscores separate the parts. The skill gives this example:

`Nike_Q2_FY24_Earnings_Update.docx`

In that example, the company is Nike, the quarter is 2 and the year slot holds `FY24`.